For a status widget at a property management firm, a front-end developer wants the ten latest things the maintenance-scheduling agent did. His workaround fetches the entire history, reverses the array and discards nearly all of it.

The beta List Events endpoint for Managed Agents sessions on Amazon Bedrock sorts on the server. Its `order` query parameter accepts `asc` or `desc` and sorts by each event's `processed_at` timestamp. The default is `asc`, which is chronological order, and that default explains why he always received the oldest events first. Asking for `desc` together with a small page size puts the newest events at the top:

```http
GET /anthropic/v1/sessions/{session_id}/events?order=desc&limit=10
```

A full transcript that reads from start to finish needs no `order` parameter, since `asc` already applies.